Cyera is a large cybersecurity company based in North America. Its AI Security platform discovers and classifies data everywhere it lives, and it knows which AI agents and identities can reach that data. Anthropic's Claude Enterprise case study on Cyera, which lists AWS as the partner, reports that Claude is the default way the company's roughly 1,500 employees work internally. The R&D organization uses Claude Code, while everyone else uses Claude Cowork, which offers agentic capabilities for non-technical knowledge work.